**Credential, setting, organization, then support**

Before sending a customer through linking a second time, an app using Claude Platform OAuth linked billing (beta) has checks to run. Look first at how the Claude API request authenticates, next at the operator-only authentication setting, and then at the customer's organization. Only a problem with that setting can be cured by relinking the same organization. If the request proves correct and the customer still displays as **Linked**, pass the ID of a refused request to Anthropic support or to your Anthropic account team, if you have one. This order applies to `403 user_profile_not_billable`.